A `422` response from the Snowflake SQL API v2 signals failure and uses the same envelope as a success, according to the snowflake-api skill in Anthropic's claude-tag-plugins repository. In it `data` is absent, `code`, `sqlState` and `message` carry the error, and `resultSetMetaData` may be absent as well. A `202` response has a body with `code: "333334"`, `statementStatusUrl`, `statementHandle` and a `message` like "Asynchronous execution in progress."